**Hooks for controlling tool calls in the Claude Agent SDK**

Hooks are callbacks that the Claude Agent SDK fires at specific points in the agent loop. They can audit, block, or transform tool calls before those calls execute, and they are paired with permissions, which lock down tool access, when an agent needs tighter control. A `PreToolUse` hook fires before a tool runs. If it rejects the call, the tool does not execute and Claude receives the rejection message instead. Both the Python and TypeScript SDKs support this event.